**Can I skip the beta header on organization webhook calls?**

*I figured beta headers in the Claude API only switch on extra behavior, and that the route itself works without them. Is that true for organization webhooks?*

No. For organization webhook endpoints (webhook endpoints that belong to your organization instead of a workspace), the beta header gates the whole API. Every request, including `GET /v1/organizations/webhooks/{webhook_endpoint_id}`, must send this:

```
anthropic-beta: webhooks-2026-10-07
```

Leave it out and the Claude API answers `404`, exactly as if the API did not exist. The response looks like a route that isn't there, so check the header first when you see that status. Sending the header doesn't replace access: Anthropic also has to turn the feature on for your organization.